**Q: Honestly, merge conflicts are what's keeping me from running Claude Code in parallel. If two branches touch the same file, I'm stuck untangling it by hand, right?**

You don't have to be. When merging Git worktree branches (each worktree is a separate project copy on its own branch), Claude Code can resolve merge conflicts automatically, based on its understanding of the changes made in each branch.

To make this part of your routine, include conflict handling in the merge prompt or in a custom command such as `merge_worktree.md` in `.claude/commands`. Tell Claude to examine the worktree's latest commit, merge the branch from the root directory, and handle any conflicts, using commands such as `git status` to list them.